A custom image for the claude-quickstarts `openshell/` sandbox demo needs a non-root user, and that user has to own `/workspace` already, because the ownership is never changed by OpenShell. The demo's own Dockerfile uses `USER sandbox`. Switching to `USER root` makes `sandbox create` stop with the error `IdentityResolutionFailed: descriptor error: workload identity must not contain UID or GID zero`, which is how NVIDIA OpenShell enforces its rule against root workloads.